**Redact: what it does to a memory version**

Redact is an operation on memory versions in Claude Managed Agents memory stores (beta). A memory version is the immutable record written each time a stored memory changes. Redacting one scrubs the content out of that historical version but leaves the audit trail intact, so the record of who did what and when survives. The operation is intended for compliance workflows, including removing leaked secrets, removing PII, and fulfilling user deletion requests.